**Prompt caching as a confound in evals**

Prompt caching can distort an eval's cost and latency comparison through run order. A variant that runs with a warm cache and another that runs cold are not measured on equal terms, so part of their difference is an artifact of which ran when. The check is to compare cache-read share across variants, using the cache-read tokens that the Claude API reports in `usage`, and to flag any comparison where that share differs materially.